A line that goes through no design step cannot receive a firm quote in the claude-for-manufacturing plugin: its price is only a ROM, and the quote sent to the customer must state that. The intake form contract attaches this rule to lines whose `geometry_path` is `A`. Older version 5 forms do not have that field. For those, `rfq-to-quote` works out the line's classification from the form's `source_documents` ahead of the design step and reports having done so, which is the contract's rule for an absent `geometry_path`.